**Q: My Claude Code session ended while it was working in a worktree, and I never exited it. If I resume without passing `--worktree`, will it start editing my main checkout?**

Normally it won't. When you resume a session that ended isolated in its worktree and that you didn't exit, Claude Code returns it to that worktree and keeps it isolated. Isolated means Claude Code blocks actions such as edits to files in the main checkout.

This applies to interactive resumes, to `--continue` and `--resume` in non-interactive mode with `-p`, and to the Agent SDK. Claude Code first verifies that the worktree is still a checkout separate from the main one and declines to re-enter if it isn't. Before v2.1.212, a non-interactive resume stayed in the starting directory.